**What goes in `{user_profile_id}` when updating a Claude API user profile? Is it my own customer ID?**

It's the profile's own ID, a string that starts with `uprof_`, such as `uprof_011CZkZCu8hGbp5mYRQgUmz9`. That is the value in the `id` field of a `UserProfile` object. The Update User Profile endpoint takes it as a path parameter, so the request line looks like this:

```
POST /v1/user_profiles/uprof_011CZkZCu8hGbp5mYRQgUmz9
```

Don't confuse it with other identifiers on the profile. An example profile also carries `"reference_id": "user_12345"` inside `external_user_details`, the details your platform states about the entity. That's a separate field. The path needs the `uprof_...` value of the profile you want to change.